**`domain_limit_exceeded` error in the Claude Tag API**

`domain_limit_exceeded` is the error code returned with `400` when a request tries to add a domain entry to a Bundle that already holds 500. Domain entries are the rules in a Bundle that allow or block matching requests, and they are added with `POST /domains`. The count of 500 includes entries that people added, as well as those created by API calls. The Claude Tag API is a beta for Claude Enterprise organizations only.